**I got `workflow_run.created` but no running event yet. Is something stuck?**

*Claude Managed Agents, dynamic workflows on. I expected the two events back to back.*

A gap can be normal. In Claude Managed Agents (beta), `workflow_run.status_running` arrives when the workflow run (the execution of the agent's multi-agent program) starts its work, and that can be a while after `workflow_run.created`. A run that starts idle, meaning paused, might get `workflow_run.status_idle` first.

You can also see `workflow_run.status_running` more than once, since it's sent each time the run resumes after a pause at the session's budget. A resume after an interrupt might not send it, so don't depend on it there. When the event does arrive, show the run as running.